**Can I view and change organization-wide rate limits from the Anthropic TypeScript SDK?**

You can view them, but the organization-level resource has no method for changing them. The beta resource `client.beta.organization.rateLimits` offers `list` and nothing else:

```ts
// GET /v1/organizations/rate_limits
client.beta.organization.rateLimits.list({ ...params });
```

With `client` as your Anthropic SDK client, that call takes a params object with no ID argument and returns `BetaOrganizationRateLimitsPageCursor`.

Don't confuse it with the similarly named workspace-level resource, `client.beta.organization.workspaces.rateLimits`, which is also in beta. That one deals with the rate limits of a single workspace and has both `list` and `update`. If you saw an `update` method for rate limits, it belonged to the workspace-level resource.